An agent built on `claude-sonnet-4-6`, `claude-opus-4-8`, `claude-opus-4-5-20251101` or `claude-haiku-4-5-20251001` can have its sessions served by workers you deploy yourself. So can one on `claude-haiku-5-5`, `claude-sonnet-5-6`, `claude-opus-5-6`, `claude-mythos-5-2` or `claude-fable-5-2`, among other supported models. The feature is self-hosted workers for Claude Managed Agents, which is in beta on Claude Platform on AWS as well as the Claude API, under the beta header `managed-agents-2026-04-01`.